`memory_store_id` is the field that says which memory store a Claude Managed Agents (beta) session should use. A memory store is persistent memory, scoped to the workspace, that survives across sessions. The field sits in an entry of the session's `resources[]` list:

```
{"type": "memory_store", "memory_store_id": ...}
```

The entry is accepted at session-create time only. A session that started without the store cannot have it added later.